Inconsistent self-evaluations were what Jamf's engineering managers once had to work with, because engineers either hurried through the form or felt overwhelmed and skipped it altogether. That account comes from Jamf software engineer Nick Benyo in a Q&A with Anthropic. He said the experience now feels to engineers like a real conversation, not awkward self-promotion, and he recalled nearly typing back "I feel so seen right now" when his own work was reframed. The change came from a self-evaluation skill that his team built in Claude Cowork.